Appliance repair technicians ask an app about service manuals, which are PDFs on the manufacturer's website. The app hands Claude a link to the manual, and answers come back fine. The developer's new step for measuring the request in advance fails on every manual.

The cause is a restriction of token counting on the Claude API. The `messages/count_tokens` endpoint returns an `invalid_request_error` for a `document` block whose source is `url` or `file`, even though the Messages API accepts both. PDFs, like images, have to be sent as base64 to be counted, under the same PDF requirements as the Messages API.

Once a manual is saved locally, Python encodes it like this:

```python
import base64

with open("/path/to/document.pdf", "rb") as pdf_file:
    pdf_base64 = base64.standard_b64encode(pdf_file.read()).decode("utf-8")
```

The encoded string is what the `document` block carries in the call to `client.messages.count_tokens`.